**Q: PHP dev here. What's the property for listing my existing agents so a Claude Managed Agents workflow can call on them?**

In PHP it's `predefinedAgents`, a list under the `workflows` setting in the agent's `multiagent` block. The spelling varies by SDK:

| SDK | List name | Parent setting |
|---|---|---|
| Java, PHP | `predefinedAgents` | `workflows` |
| C#, Go | `PredefinedAgents` | `Workflows` |
| Others | `predefined_agents` | `workflows` |

Agents in that list are predefined agents, and a workflow run can use them. They aren't the only kind. A workflow, the program the session's agent writes to run many agents, can also define inline agents itself. Either way, each agent works in its own session thread on a prompt the program wrote. Workflow runs are in beta.